Commentary in a chess club's analysis app appears live, but the "thinking" spinner vanishes too early: the developer hides it the first time any event name ends in "stop." Knowing the nesting of a Claude Messages API stream fixes this. When a raw HTTP request, for example to `claude-opus-5-6`, sets `"stream": true`, the reply is a series of Server-Sent Events (SSE) with message-level events on the outside and block-level events on the inside:

```
message_start
  content_block_start
  content_block_delta
  content_block_stop
message_delta
message_stop
```

The indentation only illustrates the layers. `message_start` opens the stream, and a content block runs from `content_block_start` through `content_block_delta` to `content_block_stop`. That first "stop" ends a block, not the reply. The stream still has `message_delta` to deliver, followed by `message_stop`, which is the closing event and the one that the spinner should wait for.